The team behind a Claude-powered language-tutoring chatbot keeps any prompt change that lifts the eval score at all. After several rounds, the kept changes look random, and some cases pass one day and fail the next with no edit in between.

The hill-climbing workflow for Claude apps (`/claude-api hillclimb`) offers a measurement of this noise at no extra effort. A no-change control, meaning the app re-run without the candidate change, is scored beside the candidate when time or an environment change has made the baseline stale. That same re-run estimates the same-environment flip rate: how often cases change result when nothing was altered. The keep gate, the threshold a change must clear to stay, should not be set inside that noise floor. A change whose effect is smaller than the noise is kept or reverted largely by chance.